**Where the prompt text goes when a generator feeds the client (Python Agent SDK)**

Prompt text yielded from an async generator sits two levels deep: under `"content"`, inside a dict stored at `"message"`. The value `"user"` appears twice, once for the outer `"type"` key and once for the inner `"role"` key. This nested structure is the user message dict shape used when streaming input to `ClaudeSDKClient.query()` in the Python Agent SDK.

```python
{"type": "user", "message": {"role": "user", "content": "..."}}
```